**Channel setup without an API request**

Channel setup in Claude Tag, the creation of a settings record for a Slack channel, doesn't depend on the Claude Tag API. A person can set the channel up in claude.ai. Claude's first use in a channel also sets it up, and that usually occurs when a person adds Claude to the channel in Slack. The API's Set Up Slack Channel request is a third route. The Claude Tag API itself is in beta and available to Claude Enterprise organizations only.